**`enableArtifact`**

`enableArtifact` is the Claude Code setting for turning the Artifact tool off. A value of `false` in any settings file (user, project, local, or managed) turns the tool off, and no file can turn it back on.

```json
{
  "enableArtifact": false
}
```

The key `disableArtifact` is deprecated, and `enableArtifact` is the one to use in its place.